**Q: Operations plugin: what background knowledge does it give Claude on suppliers, inefficient workflows and rolling out changes?**

Three skills cover those topics in the Operations plugin from Anthropic's anthropics/knowledge-work-plugins repository. A skill is domain knowledge that Claude applies automatically when relevant.

- `vendor-management` covers evaluating, comparing and managing vendor relationships, including contracts, performance and risk.
- `process-optimization` covers analyzing and improving business processes by identifying bottlenecks, reducing waste and streamlining workflows.
- `change-management` covers planning and executing organizational or technical changes through communication, training and adoption.

They are three of the plugin's six skills, alongside `risk-assessment`, `compliance-tracking` and `resource-planning`.